**A conversation about usage tiers on the Claude API**

Two engineers were reviewing their company's first week on the Claude API, the RESTful service through which code calls Claude models.

"I keep seeing the phrase 'usage tier,'" said the newer one. "Which tier did we pick?"

"We didn't pick one," her colleague replied. "Anthropic groups the API's limits into levels called usage tiers, and an organization gets assigned to its first tier automatically."

"So what does a tier decide?"

"Two kinds of ceilings, and every tier has both. One is the spend limit, which is the most our API usage can cost in a month. The other is the set of rate limits. Those say how many requests we can send in a minute and how many tokens we can use in a minute. You'll see them abbreviated as RPM and TPM."

She frowned. "We pay for what we use. Why cap it at all?"

"There are two reasons. The limits help prevent misuse of the API, and they let Anthropic manage capacity."

"Then are we stuck at this level when the product grows?"

"No. An organization can move up to a higher tier as time goes on. We can also ask for higher limits, which is worth remembering if we see a large workload coming."

"Let me repeat it back," she said. "The starting tier is assigned for us. It gives us a monthly cost cap plus per-minute caps on requests and tokens. It can rise later, and we're allowed to request more."

"That matches my understanding," he said, and they moved on to the next item.